`tar`, pointed at a volume's mountpoint, saves a session's files when Docker's disk is full in self-hosted Claude Managed Agents on Docker Compose. This optional Linux step bypasses containers, since copying through a container fails on a full disk. Run it before you delete the volume, and write the output to another disk:

```bash
(umask 077 && sudo tar \
  -C "$(docker volume inspect -f '{{.Mountpoint}}' <volume-name>)" \
  -cf - . > <file-on-another-disk>)
```